Teams reaching Claude through AWS have three listed options marked stable: Amazon Bedrock, Amazon Bedrock (bedrock-runtime), and Claude Platform on AWS. The same stable mark covers both the Anthropic managed and Google managed forms of Claude Models on Google Cloud, Microsoft Foundry, and the Claude API. The feature in question is refusals and fallback, meaning declined requests and their retry on another model, although its server-side and client-side fallback approaches are still beta.